**Q: We never used the CloudFormation or Terraform files; our platform team made the IAM roles for the EFS bucket with in-house scripts. How do we end Anthropic's access?**

**A:** Delete that bucket's IAM roles yourselves. For a customer-owned Amazon S3 bucket on Enterprise Frontier Safeguards (EFS, in beta), the way to remove Anthropic's access is to remove the bucket's IAM roles with the tool that created them: CloudFormation, Terraform, or, as in your case, your own tooling.

This is the final step of retiring a bucket. Take the bucket off every workspace first, keep it while it shows as **Draining**, and delete the roles only after the storage destination's delete finishes or your Anthropic account team tells you to. On Claude Platform on AWS the bucket stays **Draining**, so plan to keep the access.